# Reading Review Notices in Anthropic's Beta Compliance API

A review notice is a notice from Anthropic to an organization. Anthropic's beta Compliance API exposes these notices through two endpoints, both called with **GET**.

```
GET /v1/compliance/review/notices
GET /v1/compliance/review/notices/{notice_id}
```

The first, List Review Notices, returns Anthropic's notices to the organizations that the caller's API key can reach. Its default order puts the newest notice first. Reaching the organization is not enough for a notice to show up in the list, though. A notice names cases in its `case_ids`, and the list includes the notice only if the API key can read every one of those cases. A single unreadable case keeps the whole notice out of the results.

The second, Get Review Notice, reads one review notice. The caller picks the notice by placing its `notice_id` in the path.

The kind of a review notice is described by the type `BetaComplianceReviewNoticeKind`. The documentation lists four variants:

- `BetaComplianceReviewNoticeKindResponseRequested`
- `BetaComplianceReviewNoticeKindWarning`
- `BetaComplianceReviewNoticeKindQuestion`
- `BetaComplianceReviewNoticeKindActionTaken`

That list is open. Anthropic's documentation says of the notice kind: "New types can appear, so accept a type that you don't know." A client that lists notices or reads a single one should therefore treat these four variants as the documented ones and still accept a kind outside them.